**`description` and the seven dimensions that replace it (Python)**

`description` was both a grouping (`group_by[]=description`) and a returned string in the cost report of Claude's legacy Usage and Cost API. Neither exists in the beta Usage and Cost Analytics API. Structured dimensions do the job instead, in any combination, and one request can hold all seven. With the Anthropic Python SDK:

```python
import anthropic

client = anthropic.Anthropic()

rows = client.beta.organization.analytics.cost.list(
    starting_at="2026-09-01T00:00:00Z",
    ending_at="2026-10-01T00:00:00Z",
    group_by=[
        "model",
        "cost_type",
        "token_type",
        "context_window",
        "service_tier",
        "inference_geo",
        "speed",
    ],
)
```